The operations director of a logistics company wants outside help bringing Claude into her business, but she has no idea how to pick a firm that knows the work. Anthropic built a program for buyers in her position. It launched the Claude Partner Network in March 2026, alongside a $100 million investment, and added a Services Track in June 2026. Anthropic describes these steps as helping enterprise buyers find the right firms to put Claude to work inside their business, and it presents them as support for its stated goal of being the leader of AI enablement. Making sure a firm's people are properly certified is part of that help, which is the role of the Claude Certification Program.